An operator may want a self-hosted Claude Managed Agents server to handle fewer Git requests side by side than the `32` that it carries by default. The number can go as low as `1`, at which point that server carries a single Git request at once. The control for this is `git.max_concurrent_transfers`, also available as the environment variable `CMA_GIT__MAX_CONCURRENT_TRANSFERS`.